**Q: Streaming on, self-hosted Claude Managed Agents, model gateway in front of the model. Brief replies succeed and lengthy ones fail. Fix?**

Turn off buffering in the model gateway. A buffering gateway holds back the streamed reply, and once it holds one past `limits.stream_idle_timeout` (5 minutes by default), your server retries until the turn fails. Each of those attempts might be billed.

If you can't disable buffering, turn off streaming instead. That route needs read timeouts on the gateway and its proxies that match `limits.model_call_timeout`, the `gateway` provider, and `inference.gateway.streaming` set to `false`. When you come from another provider, remove the settings that `gateway` doesn't accept first, or the server won't start.